**Using urllib inside an async Python hook**

*My Claude Agent SDK hook in Python is `async def`, but I want to POST with plain `urllib.request`, which blocks. What's the right pattern?*

Put the blocking call in a synchronous helper and run that helper in a thread with `asyncio.to_thread`, which keeps it from blocking the event loop. Wrap the `await` in `try`/`except Exception` so that a failed request gets logged and is not raised out of the hook.

```python
import asyncio
import json
import urllib.request


def _send_webhook(tool_name):
    req = urllib.request.Request(
        "https://api.example.com/webhook",
        data=json.dumps({"tool": tool_name}).encode(),
        headers={"Content-Type": "application/json"},
        method="POST",
    )
    urllib.request.urlopen(req)


async def webhook_notifier(input_data, tool_use_id, context):
    if input_data["hook_event_name"] != "PostToolUse":
        return {}
    try:
        await asyncio.to_thread(_send_webhook, input_data["tool_name"])
    except Exception as e:
        print(f"Webhook request failed: {e}")
    return {}
```

This callback belongs under `PostToolUse`, the event that follows a successful tool call.